**Q: I passed configuration overrides when creating a Claude Managed Agents session, expecting every subagent to follow them. My listed test-writer didn't change. Bug?**

That's the intended behavior. Agent configuration overrides supplied at session creation apply to the agent that the session runs and to its copies, which you allow with a `{"type": "self"}` entry. Agents that a `predefined_agents` list references by ID are left as they are.

Take this list:

```json
"predefined_agents": ["agent_01J8XkN5uT3vHpLqRfWdY2", { "type": "self" }]
```

The `self` copies receive the session's overrides. The agent named by ID is a predefined agent and runs with its own configuration. Claude Managed Agents is in beta, and the `multiagent_20261001` type used for these lists is not offered on Amazon Bedrock.